**Design Note: How Anthropic and a University Divide Roles in Claude for Education**

Claude for Education involves two organizations, Anthropic and the partner university. Two areas show how their roles meet: access to data and the terms that cover it.

**Access to data.** Anthropic's default approach leaves Thumbs Feedback, the Audit Log and Primary Owner Data Exports disabled. The default allows for exceptions, because Anthropic understands that a university may have a legitimate need to access data. The path for such a case has two parties. The university is represented by its Primary Owner, the role its organization designates to manage Claude for Education accounts and their data. Anthropic is represented by Anthropic support, which the Primary Owner must contact to request and enable access.

**Terms that cover the data.** Anthropic can act in two capacities, as a data controller or as a data processor, and the applicable documents differ between them. When Anthropic acts as a data controller in providing Claude services to the university, its Privacy Policy describes how it collects, uses and shares personal information. Where Anthropic acts as the data processor, neither the Anthropic Consumer Terms of Service nor the Privacy Policy applies to use of the Claude for Education plan.

**The governing document.** What governs use of a Claude for Education plan account is the agreement that Anthropic has with the university. A user who needs its details should ask the Claude for Education administrator and should not assume that the Consumer Terms of Service describe the account.